Up to 70% of tasks automated and up to 50% less manual processing: these are the headline figures in an Anthropic customer story about a digital bank's first year with Claude. The 70% applies to targeted processes and the 50% reduction to specific processes. The bank in question is N26, which started working with Claude in 2024.